**Another message will not restart a budget-stopped Claude Managed Agents session**

Sending a follow-up `user.message` or simply waiting is not the way to continue a Claude Managed Agents session that went idle because of its budget. Only a change to the budget or its removal resumes the run. A client can tell that it is in this situation by inspecting the `session.status_idle` event: the `stop_reason` is `budget_reached`, a value that is not terminal.